**Q: Which beta flag do I have to turn on before `role: "system"` works inside `messages`?**

None. The Claude Messages API accepts mid-conversation system messages without a beta header. A mid-conversation system message is an entry with `role: "system"` placed in the `messages` array, among the `user` and `assistant` turns, once the conversation is underway.

What limits the feature is the model, not a header. These entries are allowed only on supporting models, so confirm that the model named in your request is one of them before relying on this. The opening rule for the array still applies as well: the first message must be `user`, which means a system entry cannot take the first position in `messages`.